A repository can hold both a Claude Code plugin and the definitions of a hosted agent, and the plugin's `agents/*.md` and `skills/*/SKILL.md` files look like Claude Managed Agents resources. Syncing the whole folder would create those too, because the `ant` CLI walks any directory that it receives. To create only the intended agent and environment, a developer spells out each file after `ant apply` and never passes `.` or a directory:

```sh
ant apply agents/reviewer.md environments/reviewer.yaml
```